**Q: We share a channel with a partner company. `@Claude !status` works in our internal channels but not there. Is something broken?**

Nothing is broken. A channel shared with another company is a Slack Connect channel, and Claude Tag supports a shorter list of commands in those. Five work there: `!help`, `!mute`, `!unmute`, `!restart`, and `!fast`. Since `!status` isn't among them, it doesn't run in that channel, and neither do `!configure`, `!feedback`, `!scheduled`, or `!fork`.

Your partner's people are limited further. Anyone from the other company can use `!help` and nothing else, so they can't mute or unmute a thread, restart a session, or switch fast mode with a command.